Ramp limits apply to fast mode, the Claude Platform option for higher output tokens per second, in addition to its rate limit. Fast mode has ramp limits of its own, and they come into play after a sharp increase in fast mode usage. Following such a jump, requests can return a `429` error even though the organization is still under its fast mode rate limit.